**Q: I heard Mike Krieger moved a Python project to TypeScript with Claude Code. How did he confirm the new version did the same thing as the old one?**

According to Anthropic's July 16, 2026 article on code migrations, Krieger, co-lead of Anthropic Labs, had Claude create a small script. It ran 7 real-world scenarios against both the new TypeScript port and the original Python codebase, then diffed the results. Every scenario that failed was given its own fix agent, and the loop kept running until all seven passed. Anthropic highlights this approach because many developers won't have a built-out or ported test suite to check a migration against.